Deciding what to do next on a desktop depends on seeing what the previous actions did. That is why Claude, on models that support `computer_toolset_20260801` such as Claude Opus 5.5, typically places `screenshot` at the end of a batch action, meaning a group of computer use calls returned in one response. Not every batch has that ending. To keep Claude supplied with the current screen and spare the round trip of waiting for it to ask, the application can attach a screenshot to the batch's last result as an extra `image` block.